Mei builds internal dashboards for a logistics company. She wants a table with one row for each memory tool setting on the dispatch team's agent, and she needs to know which columns she can fill.

The agent is a Managed Agents agent on Amazon Bedrock, so she reads it with the `anthropic_beta_bedrock_agent` data source in the Anthropic Terraform provider, which is in public beta. Each entry in `tools.memory_toolset_20261030.configs` carries four read-only attributes:

- `enabled`, a Boolean.
- `name`, a String that is the memory tool identifier, such as `memory_search`.
- `permission_policy`, a nested object with the permission policy for tool execution.
- `type`, a String that holds the same value as `name`.

Because `type` repeats `name`, Mei needs only one column to identify the tool. An entry whose `name` is `memory_append` also has `memory_append` as its `type`.